A print-on-demand shop's container setup is spread over several YAML files, and the stack goes by a name the founder picked. A new hire is handling the rollback from a fresh terminal that knows none of this.

For self-hosted Claude Managed Agents on Docker Compose, set up that terminal before swapping releases. If the stack uses extra Compose files, list every file in `COMPOSE_FILE`. The list includes `docker-compose.yml` itself and any `docker-compose.override.yml`, along with the extras. For example:

```bash
export COMPOSE_FILE=docker-compose.yml:docker-compose.egress.yml
```

A stack that also has an override file adds `docker-compose.override.yml` to the colon-separated list.

If the stack has a custom project name, export it as `COMPOSE_PROJECT_NAME` in the same terminal. The shop's stack needs both variables.